Suppose a coordinator spots a job sent down the wrong route and wants to know how quickly a complaint could fix the rule behind it. At Docketly, the 50-person sister company of ABC Legal, an emoji reaction flagging a mis-routed delivery can become a merged change to that delivery's routing rules within the week, according to Anthropic's August 17, 2026 customer story.

The system, called "deliveries-as-code," keeps each delivery's ruleset as a YAML file in git and uses four agents. One posts a weekly verdict to Slack. The Harvester turns people's reactions into labels. The Tuner opens a pull request on the YAML. A fourth agent pushes the merged config to the production database, and it executes only what a human has already reviewed and approved. That review is the only manual step in the loop.